Omar sells booth space for an online industry fair hosted on Zoom Events. He wants a public page that names every company taking part, opens a detail view for each one, and shows the levels of sponsorship on offer. The page only displays information.

The matching permission is `zoom_events_exhibitors:read`, one of Zoom's classic OAuth scopes catalogued in the partner-built Zoom plugin (anthropics/knowledge-work-plugins). Its description is "View exhibitor information for an event", and three APIs are associated with it:

- List exhibitors, for the directory of companies
- Get an exhibitor, for a single company's detail view
- List sponsor tiers, for the sponsorship levels

Sponsor tiers sit under this exhibitor scope, so Omar's developer can cover all three parts of the page by requesting `zoom_events_exhibitors:read`.